Four developers and a designer make up the whole product group at a small travel startup. Their founder is deciding whether to spend his energy on hiring or on helping the existing group go faster.

In the Office Hours with Boris Cherny interview, DoorDash co-founder and CTO Andy Fang offered a view that bears on the choice. Discussing how AI has sped up engineering, he said there is "so much more that a team of 3 to 5 can do." His suggestion was to invest in making that small unit move as fast as possible. The reasoning was about leverage: if the unit can be made to work 3 to 5 times faster, Fang said, that is "totally game changing for the org." Applied to the founder's situation, Fang's advice points toward putting effort into the speed of the five people already there.